A developer named Tobias, who works on a Windows PC, had a habit of typing every backslash twice in the shell commands he saved for Claude. He did the same in a skill that he wrote for his team. After an app update, he wondered whether the workaround still made sense.

It needs a review. Claude Desktop v18.57950.2 (2026-12-09) changed Bash commands in Code on Windows to keep double backslashes as written. Two backslashes in a command therefore stay two backslashes when Bash runs it. The release note told people to check saved commands and skills that doubled them. Tobias should go through his saved commands and the team skill, find each doubled backslash, and confirm that the command is still correct with both characters kept. The change was specific to Windows.